**`has_more` in the Claude API List Models response**

`has_more` is a boolean at the top level of the response from the Claude API's List Models endpoint, `GET /v1/models`. It indicates whether more results exist in the requested page direction. Direction matters when reading it: on a request made with the `after_id` cursor it concerns results further forward, and on a request made with the `before_id` cursor it concerns results further back. A value of `true` means another page can be fetched in that same direction.